Limits and credentials is the reference topic for MCP tunnels in Claude Enterprise that covers credential lifetimes and maximums. Credentials used by a tunnel have set lifetimes, and the feature as a whole is subject to maximum limits. Tokens and certificates in a tunnel deployment expire, so an operator tracks their expiry and renewal. The tokens involved include setup tokens, which the `setup` component runs with, and connect tokens.